Halfway through enrolling a large cohort, a coding bootcamp's script starts failing. Noor, the program coordinator, sees HTTP 400 on every remaining student, although the payloads look the same as the earlier ones that worked.

The script uses the Claude API's Create Workspace Member endpoint (`POST /v1/organizations/workspaces/{workspace_id}/members`), which adds a user to a Workspace. Noor should open the response body and read `error.details.error_code`. If the value is `workspace_member_limit_exceeded`, the cause is capacity: the workspace has reached the member limit that Anthropic set for it. This code arrives with HTTP status 400.

```bash
jq -r '.error.details.error_code' response.json
# workspace_member_limit_exceeded
```

The status alone does not identify the problem, because the endpoint can also return the API's general HTTP errors. Noor has the script check for this exact code and report the workspace as full.